**`endpoint.url_validation`**

`endpoint.url_validation` is the event name of the validation request that Zoom sends when you configure a webhook endpoint. As documented in the partner-built Zoom plugin for Claude (anthropics/knowledge-work-plugins on GitHub), the request has a JSON body with an `event` field set to that name and a `payload` object holding a string called `plainToken`:

```json
{
  "event": "endpoint.url_validation",
  "payload": {
    "plainToken": "random_token_string"
  }
}
```

The value `random_token_string` stands in for the token that Zoom sends.